After a merger, a furniture retailer's product-catalog pipeline may move from one cloud vendor to another, and the destination is undecided. The pipeline relies on Claude returning each catalog entry in a fixed JSON shape, so the architect checks whether that capability narrows the choice.

The capability is structured outputs, which make Claude's response follow a JSON schema sent with the request. It has stable status on all of these platforms:

- Claude API
- Amazon Bedrock
- Amazon Bedrock (bedrock-runtime)
- Claude Platform on AWS
- Claude Models on Google Cloud (Anthropic managed)
- Claude Models on Google Cloud (Google managed)
- Microsoft Foundry

Whether the retailer lands on AWS, Google Cloud, or Microsoft Foundry, or calls the Claude API directly, the feature is offered as stable. The pipeline still has to use a model that supports structured outputs, such as `claude-opus-5-6`.